Newly hired as a data analyst at a retail chain, Aiko keeps asking the same question: what data does this company have catalogued, and how does she find her way around it? Her colleagues tell her that the catalog lives in the company's data management platform, and she would like to know whether anything links that platform to Claude.

The platform is Informatica Intelligent Data Management Cloud, and the Claude marketplace lists a plugin for it. The description is a single line: "Governed catalog discovery for Informatica Intelligent Data Management Cloud." Its stated purpose, then, is discovery in the catalog, and the listing calls that discovery governed. Aiko can find the entry on the Plugins page at claude.com/marketplace/plugins, which offers plugins as a way to bring the tools you already use into every Claude conversation.